Joe Stych, Zapier's Head of Product Marketing, listed several skills his company was building in Anthropic's customer Q&A about Claude Cowork. Skills, in Zapier's usage, are reusable instructions that encode how a team works. His examples were a PMM (product marketing) homepage concepting skill that covers voice, positioning and page structure, workflows that produce a daily Slack summary, and skills for triaging Jira. Cowork is Anthropic's tool that gives Claude access to local files so it can complete tasks autonomously.